`The refresh token in CLAUDE_CODE_OAUTH_REFRESH_TOKEN was used for this attempt` is a Claude Code message that appears below a refusal. Recovery has two steps, in order. First, read the refusal printed above the message and fix its cause. Second, set the `CLAUDE_CODE_OAUTH_REFRESH_TOKEN` environment variable to a new token.